`Anthropic\Messages\TextBlock` is the class that marks a content block as text in the Anthropic PHP SDK. A message returned by the Claude Messages API keeps its blocks in `$message->content`. Testing each one with `instanceof TextBlock` selects the text blocks, and the `text` property of a matching block holds the words to echo.

```php
use Anthropic\Messages\TextBlock;

foreach ($message->content as $block) {
    if ($block instanceof TextBlock) {
        echo $block->text . PHP_EOL;
    }
}
```